**Code review: mixing cache markers in a Claude Opus 5.6 request**

The change under review adds prompt caching to a Claude Messages API call made with the Python SDK:

```python
response = client.messages.create(
    model="claude-opus-5-6",
    max_tokens=1024,
    cache_control={"type": "ephemeral"},
    system=[
        {
            "type": "text",
            "text": "You are a helpful assistant.",
            "cache_control": {"type": "ephemeral"},
        }
    ],
    messages=[{"role": "user", "content": "What are the key terms?"}],
)
print(response.usage.model_dump_json())
```

**Comment 1, on the top-level argument.** This is correct. Passing `cache_control` directly to `client.messages.create` enables automatic caching, in which the system picks the last cacheable block as the breakpoint. The final line prints the usage as JSON.

**Comment 2, on the system block.** The `cache_control` inside the text block is an explicit breakpoint, a marker attached to one content block. Explicit markers suit sections that change at a different rate from the rest of the prompt, or cases needing exact control over what is cached. Pairing one on the system prompt with automatic caching for the conversation is a supported combination.

**Comment 3, on a proposed follow-up.** The author suggested also marking the last message block explicitly. If that marker has the same time to live (TTL) as the top-level field, automatic caching becomes a no-op. If its TTL differs, for instance `"ttl": "1h"` against the 5-minute default used here, the API returns a 400 error. Leave the last block unmarked.

**Comment 4, on ineligible blocks.** No special handling is needed when the last block cannot take the automatic breakpoint. The system silently walks back to the closest eligible block, and skips caching if none exists.